A newly hired AI governance counsel wants a tool that knows how her team actually works. Generic advice about companies in general is of little use to her. She has the team's AI policy, an impact assessment the team was happy with, and a few vendor contracts.

The cold-start-interview skill fits this need. It belongs to the ai-governance-legal plugin in Anthropic's claude-for-legal GitHub repository. The skill interviews the AI governance team and draws on three kinds of material: the AI policy, a reference impact assessment and key vendor AI agreements. It then writes a practice profile, a file that records how the team practices, to this location:

```
~/.claude/plugins/config/claude-for-legal/ai-governance-legal/CLAUDE.md
```

Her three sets of documents match what the skill learns from, so the profile can reflect her team's own positions.